**Q: If Task 1 has a graphic organizer and Task 3 doesn't, shouldn't the worksheet warn kids with a little note? That seems like the friendly thing to do.**

Anthropic's `k12-lesson-differentiation` skill takes the opposite position. Its ELA rule R6, "Invisible modifications," says: "Do not announce scaffold removals to students." When a scaffold such as an organizer or sentence frame appears in Task 1 but not in Task 3, its absence is silent. The worksheet carries no label, aside or comment about it.

The rule gives two examples of wording to leave off: "(No organizer this time)" and "Try it without the frame." The scaffold simply does not appear, and students meet the task on its own terms.